The 25-child-thread limit of a Claude Managed Agents (beta) session doesn't count advisor threads. An advisor thread is the thread, named `anthropic.advisor`, that the platform spawns each time the primary thread consults its advisor model, and it terminates itself when the consultation completes. These threads have the primary thread as their parent and appear in the session's thread list, yet they occupy none of the 25 slots. Advisor models are unavailable on Amazon Bedrock.